An upgrade's migration in self-hosted Claude Managed Agents changes the database in one direction only, and there is no way to undo it. Rolling back, which means returning to the release that ran before the upgrade, therefore comes down to compatibility. If the old release accepts the migrated database, you redeploy that release and keep every record. If it refuses the database, you restore your backup and give up everything written since the backup started.